A climbing gym chain's membership agents were originally launched under a custom stack name, with an additional configuration file layered on top of the standard one. The developer doing the restore doesn't want to remember those details on each command.

For a Docker Compose restore of self-hosted Claude Managed Agents, both details go into the terminal's environment. When the stack uses extra Compose files, `COMPOSE_FILE` lists every file, including `docker-compose.yml` and any `docker-compose.override.yml`. Listing only the extra file is not enough. For example:

```bash
export COMPOSE_FILE=docker-compose.yml:docker-compose.egress.yml
```

When the stack has a custom project name, he exports it as `COMPOSE_PROJECT_NAME`. He then uses that same terminal for every `docker compose` command in the restore.